# How the restock skill guards the owner's cash

In Anthropic's Small Business plugin, the restock skill turns sales and stock data into a reorder decision, a purchase order (PO) and an email to the vendor. Several of its prohibitions concern one resource, the owner's money, and each comes with a stated reason.

The first concerns units of measure. Claude is told never to report a quantity without its dollar value, because, in the skill's words, "The owner is deciding about cash, not pieces."

Two more rules limit what enters the order. An item with zero velocity, meaning one that is not selling, is not to be reordered. Stock that is already inbound has to be subtracted before any reorder is sized, since a duplicate order of a slow-moving item can leave cash buried for years.

Approval comes in two separate stages. The owner first agrees to the buy list, which is the proposed set of items and quantities. That agreement does not authorize sending anything. The PO and the vendor email each need the owner's approval before they go out, because the PO spends money and the email spends goodwill. The skill summarizes the arrangement as "Two gates, two decisions."

The last rule marks where the skill stops. Restock stages purchase orders and pays for none of them. Payment is the job of a different command, `/pay-the-bills`, which takes over once the vendor's bills arrive and runs the match, the cash check and the payment gate.